A game studio's build administrator, Tunde, likes every tool on his servers to match. His developers' laptops run a Claude Code release that is a few versions behind the one on the proxy machine, and he is tempted to downgrade that machine so the numbers line up.

The machine runs the self-hosted Agent Proxy, and Tunde should leave its Claude Code where it is. The Agent Proxy should not be moved to an older Claude Code version, with one exception: rolling back an update. The proxy's version is tied to its Claude Code, since each Claude Code version pins one proxy version and its SHA-256 hash.

If Tunde had just updated the Agent Proxy and needed to undo that update, returning to the earlier Claude Code would be the permitted case. Matching version numbers across machines is not a rollback.